**Exit code `10` of the MCP Inspector CLI**

Exit code `10` reports that a `--load` run, the MCP Inspector CLI's load-testing mode, breached a threshold or its baseline budget. The latency and error-rate summary is printed first. The JSON error envelope on stderr then names the failed check in its `code` field, for example `load_p99_exceeded` or `load_regression`. The code appears only when a threshold (such as `--load-max-p99 250`) or a baseline is set. Without one, a completed load run exits `0` whatever its error rate.